**I thought a skill served over MCP was limited to one Markdown file. Do I have to cram my scripts and examples into it?**

No. In the Model Context Protocol (MCP) Skills Extension, SEP-2640 (created 2026-04-23), a skill is a directory. `SKILL.md` is the required file at its root, and the skill MAY also hold additional files and subdirectories such as references, scripts, examples, and assets. Each file in the directory is exposed as its own MCP resource, conventionally under the `skill://` scheme, so supporting material can stay in separate files. The extras are optional, and the layout follows the Agent Skills specification. SEP-2640 is a Final historical record, with the current MCP specification as the authority.